**Setting the workspace for Claude Platform on AWS in PHP**

A PHP project on Claude Platform on AWS tells the Anthropic PHP SDK which workspace to use. To keep the ID out of the code, set `ANTHROPIC_AWS_WORKSPACE_ID` in the environment. To state it in code, pass `workspaceId` by name when constructing the client:

```php
use Anthropic\Aws\Client;

$client = new Client(workspaceId: $id); // $id: the workspace ID
```

Either route applies to `Anthropic\Aws\Client`, a beta class that needs `aws/aws-sdk-php` and is separate from the SDK's Amazon Bedrock clients.